**Tool result block (Claude API)**

A tool result block carries the output of a tool function back to Claude after the developer has run the tool that Claude requested. It is marked with `"type": "tool_result"` and has three properties: `tool_use_id`, which matches the ID of Claude's original tool use block; `content`, the function's output converted to a string; and `is_error`, which is true if execution hit an error. In Python it looks like this:

```python
{
    "type": "tool_result",
    "tool_use_id": response.content[1].id,
    "content": result,
    "is_error": False
}
```